The Remote.com plugin for Claude ships with eight skills. Five carry the `remote-api-` prefix: `remote-api-auth`, `remote-api-forms`, `remote-api-integration`, `remote-api-onboarding` and `remote-api-webhooks`. The other three are `remote-payroll-and-payslips`, `remote-reporting` and `remote-time-off-workflow`. All eight appear under the heading "What's included" on the plugin's page in the Claude marketplace on claude.com.